Which current Claude model other than Claude Opus 5.6 suits a given budget? With a 1M context window and 128K max output available on each, price per million input / output tokens is a clear divider. From $0.10 / $0.50, with adaptive thinking and a June 2026 knowledge cutoff, there is Claude Haiku 5.5. At $2 / $10, with adaptive thinking always on and an October 2026 cutoff, there is Claude Sonnet 5.6. At $8 / $40, with adaptive thinking always on and a June 2026 cutoff, there is Claude Fable 5.2.